Someone starting a legacy modernization in Claude Code needs to state a goal, see the steps ahead and know what to type first. The code-modernization plugin, as of release 1.0.0, handles this with one entry command that asks about the goal a single time, saves it to `analysis/<system>/INTENT.md`, lays out the road and hands over the exact first command. To point it at existing code without copying anything, pass `--source <path>`, which links the code. The command is:

```
/code-modernization:modernize
```